**Reference Briefing: The Tools and Workflow of MGT Quoting**

MGT Quoting, a Claude marketplace plugin that licensed agents use to quote MGT small-business commercial insurance, provides eight tools:

- `appetite_check`
- `create_quote`
- `edit_quote`
- `get_product_create_schema`
- `get_quote_schema_catalog`
- `get_quoting_plan`
- `resolve_business_classification`
- `validate_quote`

**What the agent supplies.** The input is a plain-language description of the business. From it Claude classifies the business, checks it against MGT's appetite (the kinds of business the insurer is willing to cover), and builds the quote with the agent. The listing says coverage of products is as wide as the agent's own: all products the agent can quote through the MGT platform are included.

**The order of work.** For whichever product the agent asks about, Claude works through MGT's quoting steps. Classification of the business comes first. Claude next asks only for the details that product needs, then creates a draft quote, and validates the draft before rating it.

**Changes after the draft.** The agent can alter limits, coverages, or business details by saying so in the conversation. Claude responds by validating the quote again and rating it again.

**How the names line up.** Several tool names echo these activities. Classification appears in `resolve_business_classification`, the appetite check in `appetite_check`, drafting in `create_quote`, revision in `edit_quote`, and validation in `validate_quote`. The remaining three names all begin with `get_`: `get_product_create_schema`, `get_quote_schema_catalog`, and `get_quoting_plan`.